**Sign-in traffic going to a host that isn't on the list**

Reading network logs at a publishing house, Oyelaran notices that when editors sign in to a plugin's manuscript connector in Claude Desktop on 3P (third-party), requests go to a host he never approved. He had assumed his list of permitted servers covered everything the connector touches.

It doesn't. In Claude Desktop on 3P, `allowedPluginMcpServers` and `deniedPluginMcpServers` decide which remote MCP servers from plugins sessions connect to, and both match only the server's own `url`. Neither list checks the hosts that OAuth sign-in, client registration, and token requests go to.

Two things can point those requests at other hosts: the server's OAuth metadata and the plugin's `.mcp.json` file, where the plugin declares its servers. Oyelaran should look at those two places to understand the traffic, and shouldn't count on the lists to restrict sign-in hosts.